**Comparison: three Claude offerings for university researchers**

Anthropic says Claude can help university researchers by working through literature that spans hundreds of papers, refining a methodology section, or interpreting a dataset. Its higher education page lists several products and programs, and three of them deal most directly with research material: Claude for Research Labs, the Claude Science app, and Claude Code.

| Offering | What it is or where it works | What Anthropic says it does |
|---|---|---|
| Claude for Research Labs | It connects Claude to the databases and files a user's research depends on. | It holds context across a long conversation, helps spot gaps in the evidence, and drafts sections grounded in that material. |
| Claude Science | It is an app described as an AI workbench for scientists. | It runs analyses, searches databases, and traces every step from data wrangling to publication. |
| Claude Code | It works in a terminal or IDE, where users write and debug research code. | It works through analysis scripts, data pipelines, and computational problems while explaining its reasoning. |

Both Claude for Research Labs and Claude Science involve databases, but their descriptions stress different things. The Research Labs description centers on evidence and drafting from connected material. The Claude Science description centers on running and recording the work: the app integrates the tools researchers commonly use, produces auditable artifacts, and provides flexible access to computing resources.

Claude Code is the one of the three described in terms of writing code. Anthropic also presents it for teaching, saying that students in courses across disciplines get a collaborator to build understanding.